A client watching only the primary stream of a Claude Managed Agents session on Amazon Bedrock (beta) still sees what child threads are doing, because their state changes are cross-posted there in addition to appearing on each thread's own stream. An automatic retry after a transient error arrives as `BetaManagedAgentsSessionThreadStatusRescheduledEvent`. A thread that takes no more input is reported by `BetaManagedAgentsSessionThreadStatusTerminatedEvent`. Yielding to wait for input produces `BetaManagedAgentsSessionThreadStatusIdleEvent`, and the start of execution produces `BetaManagedAgentsSessionThreadStatusRunningEvent`. The endpoint for streaming a session's events is `GET /anthropic/v1/sessions/{session_id}/events/stream`.